An editor at a trade magazine uses an AI tool to draft background notes from industry reports. Her worry is a confident statement that no report actually supports slipping into a draft.

Anthropic's Citations feature, announced on June 23, 2025 for the new Claude 3.5 Sonnet and Claude 3.5 Haiku, ties claims to the supplied text. The reports reach the model as chunks, either sentences split by the API or pieces the user defines. Claude analyzes the query and generates a response with precise citations, based on those chunks and the provided context, for any claims derived from the source material. Anthropic says the cited text references the source documents to minimize hallucinations, meaning made-up content. The stated aim is to minimize them, and the editor can follow each citation to the passage it names.